The Claude commerce agent blueprint is, in Anthropic's words, "an open reference implementation, not a supported product." A company forks the repository and owns what it builds from it. Anthropic doesn't maintain the repository and doesn't accept contributions to it, and no service level agreement applies to the reference code itself.